**Vision: text and images in one Messages API request**

Vision is Claude's ability to read images as well as text in a request to the Claude Messages API. Since both kinds of input are accepted, one `user` message can carry a picture together with a written question about that picture, such as "What is in the above image?". The image travels as an `image` content block and the question as a `text` content block. Images can be JPEG, PNG, GIF, or WebP, and they are supplied through the `base64`, `url`, or `file` source type.